**Sending a field that the Ruby SDK's method doesn't list**

*I need to pass a body field and a header to the Claude API that aren't among the documented Ruby parameters. Can I, and how do I read an unlisted field from the response?*

Yes. The Anthropic Ruby SDK accepts extra or undocumented parameters for any endpoint under `request_options:`. Use `extra_query` for query parameters, `extra_body` for body parameters and `extra_headers` for headers. Read undocumented response properties with bracket syntax.

```ruby
anthropic = Anthropic::Client.new
value = "example"
message = anthropic.messages.create(
  max_tokens: 1024,
  messages: [{role: "user", content: "Hello, Claude"}],
  model: :"claude-opus-5-6",
  request_options: {
    extra_query: {my_query_parameter: value},
    extra_body: {my_body_parameter: value},
    extra_headers: {"my-header": value}
  }
)

puts(message[:my_undocumented_property])
```

These options override documented parameters of the same name, so supply them with trusted input only.